**Stopping Claude Code from summarizing idle conversations**

A user may prefer that Claude Code leave a long terminal conversation as it is during a break, instead of compacting (summarizing) it before the prompt cache runs out. The behavior can be turned off, provided the installed version of Claude Code is 2.1.290 or newer. The switch lives in the settings.json file, where one entry disables idle compaction:

```
"idleCompaction": false
```